A knitting pattern resizer capped Claude's output at roughly the length of its longest pattern. Scarves convert fine. Sweaters with cables and shaping end partway through the sleeve instructions.

On the Claude API, `max_tokens` is one limit that covers both thinking, Claude's reasoning before the reply, and the answer text. The developer confirms the cause by reading `stop_reason` on a failed response: the value `max_tokens` means that thinking and text together reached the limit. A cap sized for the answer alone is often too small once Claude thinks about a hard request.

Resizing a shaped sweater needs that reasoning, so the right change is to raise `max_tokens`. Lowering effort is the fix for the other case, where the request didn't need the reasoning that used up the limit.